An airline is retiring an old Slack workspace. With manual edits locked, claude.ai refuses to disconnect it, so a developer starts looking for a way to script the disconnection.

No such call exists. Some changes that Claude Tag read-only mode refuses aren't available through the Claude Tag API either, whether the mode is on or off. To make one, an organization owner must turn read-only mode off first, and the change is then made by hand. Examples include:

* Disconnecting a workspace or Enterprise Grid
* Making a refused setting change on the Slack defaults (Claude Tag's **Slack** page in claude.ai)
* Attaching a Bundle, Claude Tag's package of access, to a group direct message

While the mode is off, people can replace any setting or Bundle attachment. The Claude Tag API is a beta for Claude Enterprise organizations only.